A deployment name mismatch in the Claude Code CLI on Microsoft Foundry means that the model name Claude Code sends doesn't match a deployment in the Foundry resource. There are two fixes, and one is enough: set or pin the model to an existing deployment's name, or create the missing deployment. Pinning is done by assigning the deployment name to a model variable such as `ANTHROPIC_DEFAULT_OPUS_MODEL`. This example assumes a deployment named after its model ID:

```bash
export ANTHROPIC_DEFAULT_OPUS_MODEL='claude-opus-4-8'
```